**Is there anything in Anthropic's Zoom plugin about making breakout rooms when I embed a meeting on a web page?**

Yes. The partner-built Zoom plugin in Anthropic's `knowledge-work-plugins` GitHub repository, a Claude plugin for planning, building and debugging Zoom integrations, includes a Meeting SDK web reference titled "Web Component View: Breakout Rooms (What's Possible)". It targets questions like "How do I create breakout rooms in Component View?" Component View is one of the two view types in the Zoom Meeting SDK for web and uses `ZoomMtgEmbedded`. The file lives at `partner-built/zoom-plugin/skills/meeting-sdk/web/references/component-view-breakout-rooms.md`, and it covers which context to confirm, what programmatic control often requires, and how to answer such questions.